A wedding-planning app swaps out its venue brochures every season. The housekeeping job is meant to upload the new brochures and remove the old ones. It lists the existing files without trouble, then hits HTTP 403 on the first upload.

Listing works because the job holds `roles/claude.viewer`, the read-only Google Cloud IAM role for Claude Models on Google Cloud (Anthropic managed). Changing the set of files takes two other permissions. `files.create` authorizes `POST /v1/files`, and `files.delete` authorizes `DELETE /v1/files/{file_id}`. Among the predefined roles, only `roles/claude.admin` and `roles/claude.user` have them, so the removal step would have failed in the same way.

The developer grants the job `roles/claude.user` on the Google Cloud project. It covers both the upload and the delete, and it keeps the listing working because it includes everything in the Viewer role.